# Annotated Example: `02_protocol_metadata.json`

When Step 2 (Protocol Foundation) of the clinical-trial-protocol skill in the anthropics/healthcare repository drafts a protocol's opening sections, Claude also writes a tracking file of about 1KB, `waypoints/02_protocol_metadata.json`. Its template looks like this:

```json
{
  "intervention_id": "[from metadata]",
  "intervention_name": "[from metadata]",
  "protocol_version": "1.0 Draft",
  "protocol_date": "[current date]",
  "study_design": "[from Step 1]",
  "enrollment_target": "[from Step 1]",
  "primary_endpoint": "[generated in Section 4]",
  "duration_months": "[from Step 1 or generated]",
  "regulatory_pathway": "[IDE or IND]",
  "protocol_status": "foundation_complete",
  "step_2_status": "completed",
  "step_3_status": "pending",
  "step_4_status": "pending",
  "sections_completed": [1, 2, 3, 4, 5, 6],
  "sections_pending": [7, 8, 9, 10, 11, 12],
  "notes": [
    "DRAFT for planning purposes",
    "Protocol foundation (Sections 1-6) completed",
    "Continue to Step 3 for intervention details",
    "Requires biostatistician review",
    "Requires IRB approval",
    "Requires FDA feedback",
    "Sponsor TBD items require completion"
  ]
}
```

**Descriptive fields.** The first nine keys describe the study: the intervention's ID and name, the version and date, the design, the enrollment target, the primary endpoint, the duration in months and the regulatory pathway. IDE is the pathway for medical devices and IND is the pathway for drugs. Bracketed values are placeholders that say where each value comes from, while the version is fixed at "1.0 Draft".

**Progress fields.** The status keys show the foundation as complete, Step 2 as completed, and Steps 3 and 4 as pending. The two arrays split the twelve sections into six finished and six remaining.

**Notes.** The last array labels the protocol a draft for planning. A biostatistician must still review it, it needs IRB approval and FDA feedback, and the sponsor's TBD items remain to be completed.

This file is separate from `waypoints/intervention_metadata.json`. Step 2's list of outputs marks that other file as not updated yet and defers its update until Step 4 has completed.